**Q: Suppose Claude recognizes which curriculum my lesson's routine comes from, but I never said and the upload doesn't mention it. Is it supposed to name it?**

It is told not to. In Anthropic's k12-lesson-differentiation skill, a curriculum is confirmed when the teacher names it or the uploaded lesson references it. If it is not confirmed, Claude must never name a specific curriculum, module, unit number, lesson number or proprietary routine name, even if the material is recognizable from training. The ban covers the output documents and every chat message, and the skill labels the rule P9. The source lesson and data from the Learning Commons Knowledge Graph still inform the design, but they do so without being cited.